**Why `ant` may not use Google Cloud settings that are correctly set**

A correct project and workspace ID can still lose out in the `ant` CLI if a higher-ranking setting is present. For `ant` 1.43.0 or later to use Claude Models on Google Cloud (Anthropic managed), clear these:

- Flags to omit: `--api-key-stdin`, `--auth-token-stdin`, `--profile`.
- Credential and profile variables: `ANTHROPIC_PROFILE`, `ANTHROPIC_AUTH_TOKEN`, `ANTHROPIC_API_KEY`.
- Variables for Anthropic's Workload Identity Federation: `ANTHROPIC_IDENTITY_TOKEN`, `ANTHROPIC_IDENTITY_TOKEN_FILE`, `ANTHROPIC_SERVICE_ACCOUNT_ID`, `ANTHROPIC_ORGANIZATION_ID`, `ANTHROPIC_FEDERATION_RULE_ID`.

Each item in the list outranks the Google Cloud settings on its own.